Knowing that "something changed" is useless to an engineer whose pet-supply storefront bot on Claude Opus 5.5 assembles requests from a dozen modules. He needs the exact spot so he can search the code for it.

Under each `MISMATCH`, `prefix_diff.py` prints an attribution line. The script compares consecutive captured Claude API requests for edits that break preserved thinking, where replayed `thinking` blocks must match the conversation before them. For changed text, the line names the site, gives the first changed character and quotes both versions. For removals, it gives indexes:

```text
tools: lookup_order description changed at char 23: "...order by id." -> "...order by id. Today is 2026-09-02."
messages[1..2] removed (assistant, user)
```

The first line sends him to whatever renders the `lookup_order` description; the second, to code that shortens history. Since these lines quote changed content, the output is not safe to share.